Given a value from a `spend_limit_id` field, `GET /v1/organizations/spend_limits/{spend_limit_id}` returns that single configured row in the Spend Limits API for Claude Enterprise. A null `amount` on it says only that no numeric limit is set. Telling unlimited from included-usage-only requires the member's effective row from `GET /v1/organizations/spend_limits/effective`. The call needs an Enterprise Admin API key with `read:spend_limits`. This Python SDK example prints "none" for a null amount:

```python
import anthropic

client = anthropic.Anthropic()

spend_limit = client.beta.organization.spend_limits.retrieve(
    "spl_01AbCdEfGhIjKlMnOpQrSt"
)
amount = spend_limit.amount or "none"
print(f"amount: {amount}")
```